**Three planning questions for an async tools project**

Can a tool be added or withdrawn while a conversation with async tools is under way on the Claude Messages API? Yes: mid-conversation tool changes are supported. Which features work, but not without limits? Two of them are server-side fallback and message threads. Which one depends on the kind of organization making the request? That is inference hooks, open only to Claude Enterprise organizations.